# Decision Guide: Picking a Skill in the Daloopa Plugin for Claude

The Daloopa plugin for Claude lists six skills: `build-model`, `bull-bear`, `capital-allocation`, `comp-sheet`, `comps` and `dcf`. This guide covers three of them, matching each to the need that its description addresses.

**Do you need a workbook containing a financial model?**
Choose `build-model`. Its job is to build an Excel financial model laid out across multiple tabs, meaning several worksheets in a single file.

**Are you asking what expected future cash flows are worth today?**
Choose `dcf`. The letters stand for discounted cash flow, a valuation method that discounts future cash flows back to a present value. Daloopa's `dcf` skill pairs that valuation with sensitivity analysis, a way of testing how far the answer shifts when the inputs are varied.

**Is your question about where cash is going and what shareholders receive?**
Choose `capital-allocation`. It is listed as a deep dive into four topics:

- Capital deployment, or how a company puts its money to use.
- Buybacks, in which a company repurchases its own shares.
- Dividends, the payments a company distributes to its shareholders.
- Shareholder yield, a measure of what is returned to shareholders relative to the company's market value.

**Does none of these fit?**
Three skills remain in the Daloopa plugin, namely `bull-bear`, `comp-sheet` and `comps`.